To carry knowledge from one conversation into later ones, Claude in Claude for M365 can save notes about a user's role, projects, and feedback on its work. Two conditions must both hold: the user signed in with a Claude account, and memory is on. Content from a document Claude read may end up in a note, alongside the note's file name, the user's ID, and its last-changed time. These notes belong to a single user and are kept on the device in the IndexedDB database `claude-memory`.